**Moving a blocked browser call to your server**

When an organization or workspace setting blocks Claude API requests that come straight from a browser, the remedy is to send them from your own back end. Adjusting the browser request cannot fix it, and the credential is not at fault. The 401 identifies the case by starting with `CORS requests are not allowed for this Organization`. It finishes with `because of custom retention settings` for data retention arrangements like zero data retention (ZDR), and with `because of its settings` for all other blocking settings.